**Worked example: collecting invoices with Claude Cowork's built-in browser**

A user on macOS needs this month's invoices from a vendor portal that has no connector, and wants to keep working on something else in the meantime. Anthropic's announcement of August 26, 2026 names this kind of job as a fit for the browser built into Claude Cowork on the desktop app, alongside gathering research for a report.

*Choosing the browser.* The portal is not a page the user is already working in, so the built-in browser suits it. Had the job been updating a CRM, going through an inbox, or editing a document already open in a signed-in account, Anthropic would point to the Claude in Chrome extension.

*Preparing.* The built-in browser needs neither an extension nor setup. It is separate from the user's own browser, and Anthropic says Claude never sees the user's tabs, bookmarks, or passwords through it. Nothing is shared unless the user chooses, so to stay signed in the user brings over the portal's login from Edge. Chrome or Firefox would also work on macOS, whereas Windows and Linux users can draw on Firefox. Logins move site by site, and banking, email, and single sign-on sites are omitted unless the user includes them.

*Weighing the risk.* Anthropic says this browser has the same exposure to prompt injection as any AI agent acting in a browser, meaning instructions hidden in a page could try to redirect Claude. It says its safeguards meaningfully reduce that risk without eliminating it, and it advises beginning with trusted sites.

*Handing off.* The user gives Claude the task and returns to other work. Filling in a form or pulling numbers from a dashboard could be delegated the same way.